Budget for a fresh cache write whenever a refused request from a Claude Message Batch is retried on another model and relies on prompt caching. Nothing offsets that cost. The reason lies in what the refusal returns: a batch result with the stop reason `refusal` carries no credit token, so the retry has no fallback credit.